**Q: TLS fingerprint as a way to spot Anthropic's requests: stable enough for a WAF rule?**

It isn't, and you shouldn't build a rule on it. Fingerprints such as JA3 and JA4 are not a dependable marker for the requests that Anthropic sends to your systems from its outbound IP addresses (`160.79.104.0/21` and `153.61.208.0/20`). Any software update on Anthropic's side can alter the fingerprint, and that can happen at any time. A rule that matches today's value could then stop matching legitimate traffic, such as tool calls to your MCP server. The published address ranges differ in this respect: they are fixed and don't change without notice, although all Anthropic customers share them.